**We already set up External Storage with Anthropic outside of Terraform. How do I bring it under Terraform's management?**

Import it by its ID into the Anthropic Terraform provider's `anthropic_beta_external_storage` resource, using the `terraform import` command:

```shell
terraform import anthropic_beta_external_storage.example_beta_external_storage '<external_storage_id>'
```

The first argument is the resource address, and `<external_storage_id>` stands for the ID of the existing storage. An External Storage ID starts with `estrg_`. Through Claude Platform on AWS, storage whose `provider_config.type` is `aws` has its bucket ARN as its ID instead, in the form `arn:<partition>:s3:::<bucket_name>`.

Importing differs from creating in one respect. A create also activates the storage, which is when Anthropic checks the bucket, whereas Terraform doesn't activate storage that it imports.